Priya ran security at a small software firm and was the person Anthropic's alerts went to. She has left, her mailbox forwards nowhere, and the company is also being acquired next month. The office manager wonders whether anyone outside needs to be told.

For an organization holding any access level in Anthropic's Cyber Verification Program, the answer is yes on both counts. The customer must give Anthropic a named security contact, a specific person who may receive security and misuse alerts and is able to act on them, so a replacement for Priya has to be named. The customer must also notify Anthropic within 30 days of a material change to its security posture, ownership, headquarters, or security contact. Priya's departure changes the security contact and the acquisition changes ownership, so each is the kind of change the 30-day notice rule names.